`ANTHROPIC_BASE_URL` and `ANTHROPIC_API_KEY` are the environment variables from which the official SDK and the `ant` CLI read the address and API key of a self-hosted Claude Managed Agents server. Once both are set, a Python client built with no arguments reaches that server:

```python
from anthropic import Anthropic

client = Anthropic()
```

Every `ant` command does too, for example `ant beta:agents list`. Raw HTTP requests need a manual edit: replace `https://api.anthropic.com` in the URL with `$ANTHROPIC_BASE_URL`.